Working from Seattle, an engineering manager named Aisha is drafting a Slack message asking Claude for a recurring end-of-week summary. Her draft says only "every Friday at 3pm," and she wants the post to land mid-afternoon on her own clock, just before she wraps up.

The draft is missing one word. Claude Tag schedules run in UTC, so a message that schedules recurring work should include the timezone. She rewrites the timing as "every Friday at 3pm Pacific":

```text
@Claude every Friday at 3pm Pacific, post a digest of this channel: what closed this week, what's still open, and what hasn't moved in five days. Skip anything with a ✅ reaction.
```

The same habit applies to other work she schedules with Claude Tag in Slack, such as a sweep set for "every Monday at 9am Pacific."